The `anthropic` package is the Python SDK for the Claude API, and a minimal Messages API call with it creates a client and sends one `user` message. This example targets Claude Opus 5.6 with `max_tokens` at 1024:

```python
import anthropic

message = anthropic.Anthropic().messages.create(
    model="claude-opus-5-6",
    max_tokens=1024,
    messages=[{"role": "user", "content": "Hello, Claude"}],
)
print(message)
```

The `ant` CLI makes the same call with `ant messages create`, taking the values through `--model`, `--max-tokens` and `--message`.